**365, 60 and 30: the environment key's timeline**

An environment key in self-hosted Claude Managed Agents, the key used by processes that poll the server for work, is valid for 365 days. Two thresholds come before the end. Once expiry is within 60 days, the server chart's `helm upgrade` can renew the key that the Helm charts created. Once it is within 30 days, the server logs a warning on each request that uses the key, starting with `environment key is within 30 days of expiry`. Renewal is therefore possible a month before any warning appears.